The two-month overlap in SEP-3398 (the Model Context Protocol release process proposal accepted on 2026-10-14) links one MCP release cycle to the next. Planning for the following release begins 2 months before the current release. On the current release day, that planning ends and the following cycle's Core Maintainer review window opens. From late January to late March, the March release stabilizes while September planning runs. From late July to late September, the September release stabilizes while the next March cycle is planned.